**Q: I assumed the multi-agent-swarm launch command interviews me every time I run it. Is that right?**

No, the interview is conditional. In the version shown by the command-development skill of Anthropic's plugin-dev plugin, the multi-agent-swarm plugin's launch command enters interactive mode only when the user has not provided a task list file. Its instruction reads: "If user didn't provide task list file, help create one interactively."

Once in that mode, the Claude Code slash command tells Claude to use AskUserQuestion, the tool for asking multiple-choice questions, for three setup questions in this order:

1. How many agents to launch (header "Agent count").
2. How to define tasks (header "Task setup").
3. How the agents should coordinate (header "Coordination").